Some chat files, code-interpreter outputs among them, have no downloadable content, and the Claude Compliance API may report no MIME type for them. Where a type is reported, a value such as 'application/pdf' refers to the file's preferred downloadable variant and is found in `mime_type`. The byte size of that same variant is reported only when it is known, in the nullable number field `size_bytes` of the `FileRetrieveResponse` object.